Valid JSON in the response text isn't enough to accept a structured outputs result from Claude Sonnet 5.5. If the response ran into its token limit, discard it and try again. Such overruns come from prolonged thinking, which occurs occasionally at `low` and `medium` effort and almost never from `high` upward. Size the limit to fit thinking plus the JSON, capped at an acceptable spend for a single try. The Claude API signals the condition with `stop_reason: "max_tokens"`.